**Code review: moving a user between Claude Enterprise groups**

The pull request adds a Python helper that moves an employee from one Claude Enterprise (claude.ai) group to another through the Admin API:

```python
def move(client, user_id, old_group, new_group):
    client.beta.organization.rbac_groups.members.add(new_group, user_id=user_id)
    client.beta.organization.rbac_groups.members.remove(old_group, user_id=user_id)
```

**The add line is correct.** `members.add` takes the group ID positionally and `user_id` as a keyword. It calls `POST /v1/organizations/rbac_groups/{rbac_group_id}/members` and returns an `rbac_group_member` object.

**The remove line has its arguments backwards.** In the Python SDK, `members.remove` flips the pattern: the user ID comes first, and the group goes in the `rbac_group_id` keyword. Please change it to:

```python
def move(client, user_id, old_group, new_group):
    client.beta.organization.rbac_groups.members.add(new_group, user_id=user_id)
    return client.beta.organization.rbac_groups.members.remove(
        user_id, rbac_group_id=old_group
    )
```

The corrected call maps to `DELETE /v1/organizations/rbac_groups/{rbac_group_id}/members/{user_id}`. Its result contains `rbac_group_id`, `user_id` and `type: "rbac_group_member_deleted"`. The employee stays in their organization afterward, which is what a team move needs.

**Document the removal failures.** The API answers 404 when the user is not in `old_group`. It answers 400 when `old_group` has `source_type` `"scim"`, meaning an identity provider provisioned it and controls who belongs. Since the add runs first, either failure can leave the move half done, and callers should know that.

**Note the credentials.** Both calls need an Enterprise Admin API key with the `write:rbac_groups` scope.